# Decision guide: will a Claude data export give you what you're after?

The Claude apps offer a monthly recap on Free, Pro, Max, and Ultra plans, but not on Team or Enterprise. The recap, shown on the Reflect page in Settings while memory is on, reports your themes, most active day, peak hour, and total conversations. Several related pieces of data sit near it, and a data export covers only some of them. Match your goal to one of these cases before you export.

| You want | In the data export? |
|---|---|
| Your saved monthly recaps | Yes, except those you deleted and certain others that the app hides |
| The list of chats that a recap used | No |
| The record of the time you have Claude open | No |
| Your break reminder and quiet hours settings | No |

**If you want to keep your recaps,** export your data. The hidden recaps that are left out include one replaced by a newer recap for the same months and one whose chat, session, or task was deleted. In some cases the latter stays stored longer and may appear until it's removed.

**If you want to trace a recap back to specific conversations,** the export won't give you that mapping, since it omits the list of chats used.

**If you want to know how long you had Claude open,** an export is the wrong tool. That time is recorded, but the record isn't exported.

**If you want to review your breaks or quiet hours,** go to **Settings > Wellbeing** (or **Settings > Time and focus** in the older layout) and read them there.